Anders supports engineers whose home directories are mounted from one file server across many workstations. He rolls out Claude Code versions himself and set `DISABLE_AUTOUPDATER` to stop surprises. Then one engineer typed an update command by hand, and sessions on other workstations crashed.

`DISABLE_AUTOUPDATER` alone isn't enough here, because users can still run `claude update` and `claude install`. For Claude Code installs on shared network storage, the setting to use is `DISABLE_UPDATES`, which turns off Claude Code's own updates. Anders then installs new versions with his own tooling.

Without it, an auto-update of an npm installation on one machine runs an in-place upgrade. That upgrade removes the binary that sessions on other machines are running, and a session crashes when its executable becomes unreadable. His tooling should put each new version in its own directory beside the old ones.